A legal research service plans to bring its first law firm under Anthropic's added safeguards next week. The developer in charge wants a checklist so nothing is missing on the day.

Onboarding a customer to Enterprise Frontier Safeguards (EFS) on Claude Platform has four prerequisites in the standard flow:

* **Setup:** the service's organization is already set up to offer EFS.
* **Eligibility list:** the newest version of Anthropic's list, against which customers are matched.
* **Matching script:** the script plus its instructions, supplied by the Anthropic account team.
* **Credential:** one for onboarding calls, with the Developer role or higher.

The credential must come from the organization that carries the customers' traffic. If the service has more than one organization, the developer should confirm which of them carries the law firms' requests before choosing it.